Kenji, a graduate student in oceanography, types nearly the same long instructions into Claude Code many times a week while working on his lab's analysis scripts. He wants a short way to start the routines that he repeats.

One category of the Claude Code Setup plugin addresses this. The plugin analyzes a codebase and recommends tailored Claude Code automations, and its Slash Commands category covers quick workflows. Three commands are given as examples:

```
/test
/pr-review
/explain
```

Claude uses the plugin's skill to scan the codebase and recommend the top 1-2 automations per category, so Kenji would see one or two slash commands suggested for his scripts. The same scan also covers MCP servers, skills, hooks and subagents. He can begin by asking "help me set up Claude Code". The plugin's skill only analyzes and doesn't modify files.